# Decision guide: retry, restart or escalate a Claude Tag message?

Some messages from Claude Tag, Claude's Slack integration, clear on a second attempt and others never will. Match the wording before changing any settings.

**"Claude couldn't check your Slack workspace right now."** *Retry.* The sender sees this in a channel shared across workspaces in a Slack Enterprise Grid when Claude couldn't finish checking their workspace, so they should mention Claude again. Escalate when the notice keeps returning and the Claude app isn't installed for the entire Slack organization: a Slack Org Owner or Org Admin then installs it across the Grid.

**"Couldn't load Slack scopes. Reload the page to try again."** *Reload.* Admins see this banner at `claude.ai/admin-settings/claude-tag`, on the **Slack** page or a workspace or channel page. Despite the word "scopes", it isn't a Slack permissions problem. A request to Claude's backend for the scope list failed, and the configuration remains intact.

**"Couldn't load Claude's access. Try again."** *Select Retry.* This is the same failure as it appears on the **Claude's access** tabs. For either loading error, one more attempt is usually enough. When it persists across reloads, check status.anthropic.com for an active incident and try again in a few minutes. Should it continue with no incident posted, send Anthropic support (support.claude.com) the time it happened.

**"This channel is now shared across multiple workspaces, so this thread's earlier session can't continue here. Please @-mention me in a new thread."** *Start a new thread.* The channel became shared after this thread's session began, which leaves the session tied to one workspace's configuration. That session can't continue in the old thread, whereas a new thread picks up the channel's current sharing.